A crossword publishing tool has a middleware rule: whenever the stored connection request contains `idp_hint=claude` and nobody is logged in, redirect to Claude. A code reviewer asks what happens when a person comes back from Claude still logged out. The rule would fire again, and again after that.

In the beta flow for signing up with Claude from a connector, `idp_hint=claude` is the parameter that Claude adds when a person chooses **Continue with Claude**, and it asks the authorization server to skip its login form. The server should act on it only once for each saved request from Claude. That limit keeps the person from getting stuck in a redirect loop. The developer can record on the saved request that the parameter has been used and ignore it afterward. Signing in with Claude is a Beta Service, so behavior can change.